**Keeping a repaired `docker-compose.yml` through a retry**

Re-extracting the release archive wipes out corrections to the new `docker-compose.yml`, so some preparation failures in self-hosted Claude Managed Agents on Docker Compose are retried without that step. Before retrying, set aside any changes to the new `.env` and `compose.config.yaml`, which get overwritten. Follow the instruction in the error message, adding database or volume names to the old `.env` only if it requests them. Then, from the old Compose directory and in the terminal you already had open, repeat only two commands. This partial retry applies when the error came from `keep-names.sh` or `cp`.